Two colleagues at a furniture retailer ask Claude about the same unlisted competitor. The copywriter types "get me ads from X," while the team lead asks "is X in the library?" Both searches find nothing, yet Claude answers them differently.

The QuickDesign skill separates two intents behind a zero-result search in Spy Brands, QuickDesign's competitor ad library. The copywriter's request is ad-seeking, so the missing brand is a blocker, and Claude proceeds to confirm and then add it with `quickdesign spy add`. The team lead's question is exploratory, like "do we have X?" or "list brands matching X." Claude reports the miss and offers adding the brand as one option without pushing, because the lead wasn't necessarily asking for the data.

Neither case permits an add without confirmation. The add hits Meta Ad Library and inserts a public-database row, so the copywriter is also asked first.